**Using Vertex AI without personal gcloud credentials**

People who run Claude Code against Vertex AI can authenticate without relying on their own gcloud credentials, provided their organization is managed in Anthropic's Enterprise Admin Console. Version 2.1.340 introduced the replacement, which takes the place of those personal credentials. It appears in the `/login` command as Google sign-in.